**I was told HIPAA readiness isn't offered when you use Claude through Claude Platform on AWS. True?**

No, HIPAA readiness is available on Claude Platform on AWS. You enable it through the **HIPAA compliance** card in the Claude Console, and three conditions apply. Your organization must have an active private offer for Claude Platform on AWS. It must not have a Zero Data Retention (ZDR) arrangement; an organization with ZDR has to set up a separate organization in another AWS account, with its own active private offer. And the person enabling it must sign in to the Claude Console with the Admin role.

Treat the step as one-way. After HIPAA readiness is enabled for the organization, the configuration is permanent, and an administrator can't disable it.